Freight dispatchers use an agent that reads port notice pages and calls the company's own truck location tool. Its developer expected the fetch allowance to reset with every Messages API request, but the fourth request in an exchange hit the limit immediately.

The `max_uses` parameter of Claude's web fetch tool counts per turn, and one turn can span several requests. A request continues the turn when it resumes after `pause_turn` or when its last message contains only `tool_result` blocks. Returning truck locations is the second case, so fetches from the earlier requests still count.

Two exceptions apply. Earlier fetches that Claude ran from code execution through dynamic filtering (code that trims fetched content) are not carried forward. A turn resumed with a resumption token, part of the beta Resumable Messages, is limited per request and can exceed `max_uses` overall.